Running tools in your own container does not make that container the home of everything an agent uses. Two kinds of content arrive as per-session copies of data that Anthropic stores: the agent's skills and the contents of any attached memory stores. Edits to memory then travel the other way and sync back to Anthropic. This copy-in and sync-back behavior applies to Claude Managed Agents environments created with `config.type: "self_hosted"`, known as self-hosted sandboxes.